An Excel financial model whose formulas actually work, an advanced analysis of an uploaded dataset, a report with charts and visualizations, or a slide deck built from an existing document can all be produced by describing them to Claude in a chat. None of these jobs requires the person to have specialized software skills. They are handled by code execution and file creation, the Claude capability that runs code to generate professional documents.